# Design note: thinking blocks in a cached tool-use loop on Claude Opus 5.6

**Context.** Our research agent calls Claude Opus 5.6 through the Messages API with thinking and prompt caching. Each turn can return a thinking block, which holds Claude's reasoning, and a `tool_use` block. We run the tool, then send the history back with a `tool_result`.

**Decision 1: no markers on thinking blocks.** The API does not allow `cache_control` on a thinking block, so our request builder never places one there. The blocks get cached anyway. When we pass them back with tool results to continue the conversation, they are stored as part of the request content, and this caching behavior occurs even without explicit `cache_control` markers.

**Decision 2: tool turns carry only tool results.** With thinking in use, the cache remains valid when user messages consist solely of tool results. Claude Opus 5.6 also preserves thinking blocks by default when other user content is added, but models such as Claude Haiku 4.5 strip them and invalidate the cache. Keeping tool turns free of extra text protects those turns if we switch models.

**Decision 3: cached thinking goes in the budget.** A thinking block read from the cache counts as input tokens in usage metrics. Our cost estimates and token budgets therefore include earlier thinking that is read back, and they use the sum of `cache_read_input_tokens`, `cache_creation_input_tokens` and `input_tokens` as the input size.

**Decision 4: the prefix stays fixed.** The `tools` array and top-level system prompt remain as first sent. On models that support mid-conversation system messages, a new instruction travels as the text of an appended `{"role": "system"}` message.